Defining tools, defining and accessing resources, and defining prompts and using them in a client are taught together in Claude Academy's course "Claude with Google Cloud's Vertex AI". Alongside those lessons are ones on MCP clients, setting up a project, the server inspector and implementing a client. MCP stands for Model Context Protocol, which is also the name of the module that contains them.